The offset self-check is Part 3 of the Claude for Manufacturing time interview and is described as the point of the whole interview. It treats the declared time configuration as a claim and tests it against data in four steps. Find one event recorded in two systems. Convert both timestamps into a single zone using the per-source clock declarations from Part 1. Compare them, expecting agreement to within the systems' own recording granularity. Report the observed skew, the difference between the two, whether or not it is zero, because a zero result is a confirmed configuration.